**Looking for generated files in `response.container` and finding nothing useful. Wrong place?**

Yes. That object gives you a container `id` for reuse. Files that Claude saves to its output directory while using the code execution tool are reported as file IDs inside the tool result blocks of the response content. In Python, check two `type` values and then read the nested list on the `response` from `client.messages.create(...)`:

```python
file_ids = []
for item in response.content:
    if item.type == "bash_code_execution_tool_result":
        if item.content.type == "bash_code_execution_result":
            for output_block in item.content.content:
                file_ids.append(output_block.file_id)
```

Your application then downloads each ID with the Files API. Only files at the top level of the output directory, `$OUTPUT_DIR`, are captured; files written elsewhere remain in the container.